**`User` and `Campaign` fields in Salesforce**

`User` and `Campaign` are Salesforce sObjects (object types) included among the common objects in the salesforce-api skill reference of the claude-tag-plugins repository. For `User`, the listed fields are `Name`, `Email`, `Username`, `Alias`, `IsActive`, `ProfileId` and `UserRoleId`. For `Campaign`, they are `Name`, `Type`, `Status`, `StartDate`, `EndDate`, `IsActive`, `BudgetedCost` and `ActualCost`. The two lists have `Name` and `IsActive` in common.